`TOOLS.md` is the file in which a Binder Gauntlet user tells Claude how to call each design tool on their machine, and it is where the guide (anthropics/life-sciences) sends users when a generator or structure predictor crashes on start or cannot be found. Likely causes are a tool missing from the path, absent weights, or an unset scratch-directory or environment variable. The fix is to record the exact working command and any environment variables in `TOOLS.md`, and to make the setup tool check run each tool's smallest example before the real session. According to the guide, Claude can usually work around failures that reach a log, but not silent ones.